**What actually happens in one round of `/claude-api hillclimb`?**

*I'm new to this and only know that it's meant to improve my Claude app's eval score. What gets done and written each time?*

A round is one pass of the improvement loop, and its files go in a numbered directory written `vN/`. The change to your codebase is applied first and recorded in `vN/change.*`, so there is a record of what was tried. The eval then runs against the changed app. Once the run has finished and its results are verified on disk, `report.html` is regenerated with the report builder, in either its full or its lite form. You are told the score and the path, and the next change is picked.